**Going back to programs in home directories**

To have Claude Desktop place the remote server and Claude Code in SSH hosts' home directories once more, an administrator disables the preinstalled-programs key, and users then quit and reopen the app. The cost is that any host unable to run programs from a home directory becomes unusable for Claude Desktop. Running work gets interrupted too, so warn users and wait for idle hosts. An update hold that existed solely for this key should be lifted. The value to deliver is `false`, for `sshHostProgramsPreinstalled`.